On macOS, `/tmp` is only a symlink to `/private/tmp`, and the Seatbelt sandbox checks the resolved path, so `/private/tmp` is the directory to allow for Claude Code's runtime files. Linux and WSL2 use `/tmp/claude` for the same purpose. Both defaults apply unless `CLAUDE_CODE_TMPDIR` is set. Add `~/.claude`, `~/.claude.json`, and the project directory, and you have the minimum set of write grants for running Claude Code inside the sandbox runtime, the beta research preview package `@anthropic-ai/sandbox-runtime`.